Users of a slide-deck generator report that a few downloads have failed since the database was put back to an earlier copy. The developer has been clicking through files one at a time to see which still open, and there are hundreds left.

The product runs on self-hosted Claude Managed Agents and uses the Files API. For a restored deployment that uses the Files API, one command lists the files whose contents are gone:

```bash
cma-server files audit
```

The instructions for running it are in the documentation inside the new release's archive, the release that was running before the rollback. If the restore didn't change releases, "new" simply means the release in use.

Running the audit is part of the cleanup after a restore. Files API outputs written after the backup are lost in a restore, so needed ones should be downloaded while the new release is still running.